A stored reply mode can't be cleared through the Claude Tag API (beta, Claude Enterprise organizations only). The reply mode is the Claude Tag setting for how Claude takes part in a Slack channel. Normally, setting a value to `null` makes a channel or workspace inherit it again, but a request that clears a stored reply mode returns `400`. Leaving the reply mode out of an update keeps its value.